Claude Code remote control, a capability in Claude Enterprise custom roles, lets members control Claude Code sessions that are running on their own computer from claude.ai/code or Claude Mobile. It has a prerequisite: the Claude Code cloud sessions capability is required. With cloud sessions turned off, members can't use remote control.